A school's timetable assistant notices when Claude's input for `save_timetable` is malformed, and its developer has been gluing together an error string by hand, which breaks whenever the input contains quotes.

The tool streams with `eager_input_streaming: true`, so the Claude API leaves validation to the client. A client that still holds the `tool_use` block, meaning a manual loop after `finalMessage()` or `get_final_message()`, or raw SSE, skips the tool and returns the raw text so that Claude can retry:

```json
{
  "type": "tool_result",
  "tool_use_id": "toolu_01...",
  "is_error": true,
  "content": "{\"INVALID_JSON\": \"<the unparseable input you received>\"}"
}
```

The `content` wrapper must come from a JSON library, because string concatenation leaves quotes in the bad input unescaped:

```python
content = json.dumps({"INVALID_JSON": raw_input})
```

If the SDK raised before the block completed, there is no `tool_use_id`, and the request is re-issued instead.